**Progressive feature discovery**

Progressive feature discovery is an onboarding pattern in the marketplace-considerations reference of the plugin-dev plugin's command-development skill. A Claude Code slash command performs its main functionality first and afterwards shows a tip about a further option, together with a pointer to more tips. In the sample, `/command` is a placeholder name and the tip concerns a `--fast` flag:

```markdown
💡 TIP: Did you know?

You can speed up this command with the --fast flag:
  /command --fast [args]

For more tips: /command tips
```